**Seeing `pptx`, `xlsx`, `docx` and `pdf` in your own console (Python)**

Four Anthropic-managed Agent Skills appear when a Python program asks the Claude API what is on offer: `pptx`, `xlsx`, `docx` and `pdf`. With imports done and a Python SDK `client` already created, three lines produce the list:

```python
skills = client.skills.list(source="anthropic")
for skill in skills.data:
    print(f"{skill.id}: {skill.display_name}")
```

Every printed line pairs an identifier with a display name. The request goes to the Skills API through `client.skills.list`.